Claude Opus 5 and its recommended migration target, Claude Opus 5.6, compare as follows (prices are input / output per million tokens):

| | Claude Opus 5 (legacy) | Claude Opus 5.6 (current) |
| :---- | :---- | :---- |
| Price | $5 / $25 | $4 / $20 |
| Thinking | Adaptive | Adaptive (always on) |
| Default effort, Claude API | `high` | `medium` |
| Reliable knowledge cutoff | May 2026 | Oct 2026 |
| Context window | 1M | 1M |
| Max output, synchronous | 128K | 128K |